Claude Tag, which adds @Claude to a channel, can post a summary of the week's requests as a routine, a job that recurs at a time you give. The summary covers the channel's requests, including posts that did not tag Claude. When you ask for the weekly routine in a channel such as an IT help channel, add your time zone to the time you specify.